**I want Claude to summarize the PDF attached to an email in my Gmail. Can it? And is there anything else the Gmail connection struggles with? My mailbox is huge.**

Claude can't open that attachment directly through the Gmail connector. For attachments, the connector provides metadata only, and their content is not directly accessible, even though Claude can search and read the emails themselves. Two other limits are worth knowing. Some advanced Gmail filters may not be supported, and performance may vary for large mailboxes like yours.